A boat dealership tracks individual vessels, which fit none of the standard kinds of CRM record, and its IT contractor needs to read and update them through the API. HubSpot supports this with custom objects, each defined by a schema. The HubSpot plugin's API reference in anthropics/claude-tag-plugins places schemas under `/crm-object-schemas/v3/schemas`, where `GET` lists them and `POST` creates one. Adding `/{id}` allows `GET`, `PATCH` and `DELETE` for a single schema.

A schema includes `objectTypeId` (in the form `2-<n>`), `fullyQualifiedName` (in the form `p_<name>`), `properties`, `associations`, `primaryDisplayProperty` and `requiredProperties`.

Once the schema is defined, the vessel records themselves are created, read, updated and deleted through the ordinary object endpoints, using either identifier:

```
/crm/v3/objects/{objectTypeId}
/crm/v3/objects/p_{name}
```